**Q: Does telling my Claude agent to write less really matter for cost? I figured a few extra paragraphs were negligible.**

Extra paragraphs cost more than they appear to, for two reasons. Output tokens are priced at five times input tokens on Claude Haiku 5.5, Claude Sonnet 5.5, Claude Opus 5.5, Claude Fable 5.2, and Claude Fable 5.1. An agent loop then adds a repeat charge: every token the model writes returns as input on every later turn, so a long answer is paid for again and again. Ask in your prompt for shorter answers, sized to what you will read. Lowering `max_tokens`, the cap on a single response, won't do this for you, because the model can't see it and cut-off turns are still billed.